Priya writes C++ desktop software for a language school, and she has been asked to make a Windows program that enters a live video call on its own. She wants a full program to compile and study before she writes her own version.

The partner-built Zoom plugin in Anthropic's knowledge-work-plugins GitHub repository has one. The plugin is a Claude plugin for planning, building and debugging Zoom integrations. Its video-sdk skill has a Windows example titled "Session Join Pattern", at `partner-built/zoom-plugin/skills/video-sdk/windows/examples/session-join-pattern.md`.

The example describes itself as "Complete working code for initializing the SDK and joining a session." The code is a single `main.cpp` for the Zoom Video SDK. It contains the delegate class that receives SDK events, a config loader, functions to initialize, join and clean up, and a `main()` that runs them.